**How can I tell whether my GKE cluster still has `v1alpha1` sandbox resources? It runs self-hosted Claude Managed Agents.**

Print the stored versions of four Agent Sandbox custom resource definitions. Note that the first has a different suffix from the other three:

```bash
kubectl get crd sandboxes.agents.x-k8s.io -o jsonpath='{.status.storedVersions}'
kubectl get crd sandboxclaims.extensions.agents.x-k8s.io -o jsonpath='{.status.storedVersions}'
kubectl get crd sandboxtemplates.extensions.agents.x-k8s.io -o jsonpath='{.status.storedVersions}'
kubectl get crd sandboxwarmpools.extensions.agents.x-k8s.io -o jsonpath='{.status.storedVersions}'
```

If `v1alpha1` appears, you need to migrate to `v1beta1`, the API that GKE's automatic upgrades put in its place. These commands cover only the cluster. Each install of the sandbox Helm chart needs its own check, because `v1alpha1` in any install also calls for migration.